**Failure to exhaust administrative remedies template (claim-chart skill)**

Failure to exhaust administrative remedies is an affirmative defense with three baseline elements in the claim-chart skill's element templates, in Anthropic's claude-for-legal repository. A statute or regulation requires administrative exhaustion, the plaintiff did not complete the required administrative process, and no recognized exception applies. The entry offers futility and irreparable harm as examples of such exceptions, and the list of exceptions is left open.